# Cost questions about moving to Claude Fable 5.2 and Claude Mythos 5.2

**How much lower are the Claude Mythos 5.2 rates?**
Per million tokens, input falls from $10 USD on Claude Mythos 5.1 to $8 USD, and output from $50 USD to $40 USD. Prompt cache reads go from $0.25 USD to $0.20 USD. Each of the three is 20 percent lower. Claude Fable 5.2 has the same input and output change relative to Claude Fable 5.1. Cache read prices vary by model, so the $0.20 figure is a statement about Claude Mythos 5.2.

**Will the bill drop by the same percentage?**
Only if token counts stay the same, and that has to be measured. After leaving Claude Fable 5.1, run the effort sweep again on your own evals to compare effort levels, then set fresh baselines for cost and latency.

**What could push a coding agent's spending up?**
Subagents are one candidate, as they can account for much of what a session costs. Anthropic saw Claude Fable 5.2, in an agentic coding product at higher effort such as `xhigh` and `max`, start subagents to check its own work. On identical tasks, Claude Fable 5.1 did not.

**Our prompts tell the model not to deliberate, and `max_tokens` is small. Does that still work?**
It can break. A line that usually kept Claude Fable 5.1 from thinking doesn't hold Claude Fable 5.2 back at `medium` effort and above, and thinking counts toward `max_tokens`. The request can exhaust its tokens before any text appears. Lower the effort or raise the limit.

**Is there anything else to audit?**
Review the system prompts, skills, and other instructions written for earlier models.